Marcus wrote a Claude Code skill that drafts commit messages, and he gave it its own `model` value, different from the one his session uses. He expected a quick side job, but running it late in a long session produces a sluggish, pricey turn.

When a skill's or command's `model` value applies and differs from the session's current model, Claude Code treats that turn as a model switch. Each model has a separate prompt cache (the saved processing of earlier content), so the request reads the entire conversation history with no cache hits. The change is temporary: the session model resumes on his next prompt.

With `context: fork` set, the outcome differs. The `model` value then goes to a subagent, which has its own cache, instead of switching the model for that turn of Marcus's main conversation.